**Two Messages API responses, read field by field**

The smallest useful request to the Claude Messages API names a `model`, a `max_tokens` limit and a list of `messages`. In the Python SDK it looks like this:

```python
import anthropic

message = anthropic.Anthropic().messages.create(
    model="claude-opus-5-6",
    max_tokens=1024,
    messages=[{"role": "user", "content": "Hello, Claude"}],
)
```

Here `content` is a string, though a request may also give an array of blocks. The response from Claude Opus 5.6 has an `id`, a `type` of `"message"`, a `role` of `"assistant"`, the `model`, a `stop_sequence` (`null` here) and a `usage` object that counts `input_tokens` and `output_tokens`. Its `content` is an array of blocks, such as `{"type": "text", "text": "Hello!"}`, and its `stop_reason` is `end_turn`.

A second request shows how two of those fields change. It goes to Claude Opus 4.5 (`claude-opus-4-5-20251101`, deprecated on Anthropic-operated platforms), asks a multiple-choice question, sets `max_tokens=1`, and ends `messages` with `{"role": "assistant", "content": "The answer is ("}`. That final message is a prefill: text that the developer writes in an `assistant` message and places last, so that the model continues it. Only Claude 4.5 and earlier models that aren't retired on the platform in use accept one, and Claude Opus 5.6 would return a 400 error.

| Field | Greeting request | Prefilled request |
| --- | --- | --- |
| `text` | `Hello!` | `C` |
| `stop_reason` | `end_turn` | `max_tokens` |
| `usage.output_tokens` | 6 | 1 |

The `text` of `C` is the continuation alone. Code that wants `The answer is (C` has to join the prefill and that value. The `max_tokens` stop reason is expected, because the limit of one token ended the response. A longer answer would need a higher limit.